**Every month-end I compare PayPal to QuickBooks by hand and something never matches. Can Claude do that comparison?**

Yes. The `/close-month` skill in the Claude for Small Business plugin has Claude reconcile accounting against payments, which covers QuickBooks transactions against PayPal settlements. Claude compares what each system recorded, matches entries by amount and date, and lists whatever doesn't line up, such as missed settlements, missed deposits and fee mismatches.

Asking Claude to close out a month, reconcile the two systems and flag anything that doesn't match starts the skill. Claude prepares the reconciliation, while the decision about what to change in your books belongs to you and your accountant.